**Q: Our Java service has always treated a session's status as a string. After an agent was paused on our self-hosted Claude Managed Agents server, reading it threw an error. Isn't `status` always a string?**

Not during a pause. For each of the paused agent's sessions that hasn't ended, the `status` field in the response is an object like the agent's status object, which has a `type` such as `pausing` or `paused`. In C# and Go the field is spelled `Status`.

Java is one of the SDKs that can throw an error when your code reads that field. The others are C#, PHP, Ruby, and Rust. This Python code reads session status safely:

```python
client = Anthropic()

agent = client.beta.agents.retrieve("agent_local_011CYm1BLqPXpQRk5khsSXrs")

for session in client.beta.sessions.list(agent_id=agent.id, include_archived=True):
    print(session.id, session.environment_id, session.status)
```